Three specialists assemble a sales proposal in one Claude Managed Agents tutorial from anthropics/claude-cookbooks: a researcher that searches the web, a librarian that reads files, and a pricer that follows rules. Each has a scoped toolset, and the tutorial explains why scoping tools per role matters. A coordinator, set up through the `multiagent` field, runs them and consults an `advisor` roster entry before it writes. The event types `thread_created` and `thread_message_received` are taught in the same place, `CMA_coordinate_specialist_team.ipynb`.